Puzzled by an initialization step that never seems to happen, a developer at an elevator servicing company keeps searching for a way to trigger it. The dispatch assistant's connection was deployed with `kubectl apply`, using a server certificate that the company issued.

The behavior is expected. A Claude Enterprise MCP tunnel has a certificate option, and when that option is your own server certificate, setup doesn't run. Deployments made with `kubectl apply` require exactly this option, so the procedure for running setup again has nothing to do on this install.

The rule follows the certificate option, so it also covers a Helm, Argo CD or Docker Compose install that uses its own server certificate. Using your own certificate authority (CA) is a different case, in which setup can be run again: for example, with `--set setup.force=true` on Helm.